Tomás is a support agent at a bicycle retailer. Customers keep asking how to measure themselves for a frame, and he wants a clear reply that he can reuse. The other agents get the same question every week.

In Claude Tag, Claude works inside the team's workspace like a colleague, and the place for a request depends on who could use the result. Since anyone on the support team could use this reply, Tomás asks Claude in the public channel where support work happens rather than in a direct message.

There, the other agents can read the answer instead of asking again. A teammate who knows the product range better can correct a detail in the thread, and Claude reads that reply. The tools, instructions and routines already set up for the channel work for Tomás's request too.